**Size, capacity and payment for Claude requests**

How large is a message, measured in tokens, ahead of submission to Claude? Token counting answers that. How does a request draw on the Priority Tier capacity that an organization holds? That is the role of service tiers on Claude Platform. How can the customers of a product cover its Claude usage from a Claude organization of their own? The Messages API feature for this is linked billing.